A travel-planning app has one expensive agent doing everything: looking up routes, comparing hotels and drafting the itinerary. The team wants the routine lookups done by something cheaper, and the hotel comparison done by a helper with its own instructions.

A roster in Claude Managed Agents (beta) fits this. The roster is the list `subagents.predefined_agents` inside the agent's `multiagent` block of type `multiagent_20261001`, a type available outside Amazon Bedrock. The main agent hands well-scoped tasks to the listed agents, which can be cheaper workers or specialists with their own system prompts and tools.

Each roster agent works in its own session thread, an event stream with a separate conversation history. The team can list these threads and stream them to see what the hotel specialist is doing. The main agent can also have an advisor, a model it consults mid-turn, alongside the roster.